**What timeouts should I set for Claude Code self-hosted runners? Shutdown grace period and liveness probe.**

The Claude Code 2.1.345 changelog gives a figure for each. For shutdown, allow a runner at least 110 seconds to stop. That advice comes with a change to `--push-outcome-on-release`, under which a slow push can hold its session for up to 15 minutes.

For the liveness probe, allow two minutes or more. As of 2.1.345, on-demand runners keep trying to register, and the `/healthz` endpoint doesn't answer while they do.